# Worked example: resuming a paused turn on a message thread

An application runs a long task on `claude-opus-5-6` using a message thread together with Resumable Messages, a Claude API beta that continues a paused turn from a resumption token. The thread holds the turn's complete blocks on the server, and holding the token is the application's job. Every request of the thread sends two beta headers: `message-threads-2026-08-12` and `resumption-2026-10-08`.

The latest response, `msg_01XFDUDYJgAACzvnptvVoYEL`, pauses and returns a token. The application first saves the token, the conversation and the complete blocks. The local copy matters because a thread's server storage expires long before the token does. The code also checks that a token exists, since a response on a thread might not receive one.

It then sends a continue request pointing at that paused response. `messages` is empty, and `system` and `tools` are omitted:

```json
{
  "model": "claude-opus-5-6",
  "max_tokens": 32768,
  "messages": [],
  "thread": { "type": "continue", "previous_message_id": "msg_01XFDUDYJgAACzvnptvVoYEL" },
  "resumption": { "type": "enabled", "token": "Er0BCkYIBxgC..." }
}
```

Suppose this request returns an `error_code` beginning with `thread_`. The application follows the thread error table. If it resumes with the full conversation, whether in a new thread or with no `thread`, the request carries `system`, `tools`, the earlier turns, the complete blocks, the same token and the same beta headers. A new thread does not lift the limit on which fields can change.

Should error handling produce a newer response instead, that response counts as the next one in the turn. If it paused too, its token is the one to use from that point.